**Code review: passing cached search results to Claude with the Python SDK**

The function under review sends previously cached results to the Claude Messages API as `search_result` blocks, which are text passages labeled so the model can cite them.

```python
from anthropic import Anthropic
from anthropic.types import TextBlockParam, SearchResultBlockParam

client = Anthropic()

def ask(cached, question):
    blocks = [
        SearchResultBlockParam(
            type="search_result",
            source=item["source"],
            title=item["title"],
            content=[TextBlockParam(type="text", text=item["text"])],
            citations={"enabled": True},
        )
        for item in cached
    ]
    return client.messages.create(
        model="claude-opus-5-6",
        max_tokens=1024,
        messages=[
            {
                "role": "user",
                "content": blocks + [TextBlockParam(type="text", text=question)],
            }
        ],
    )
```

**Placement: approved.** Results cached from previous queries are a good fit for top-level user content. The same goes for content pre-fetched by your search infrastructure, output from external search services, and test or development data.

**Request shape: approved.** Both types come from `anthropic.types`, the results and the question share a single `content` list, and leaving out a tool definition is correct for this method.

**Mapping citations back: one caution.** Each citation reports a `search_result_index`, and in this one-message request `cached[search_result_index]` finds the matching item. That lookup breaks once earlier turns or tool results add search results, because the 0-based index runs over all `search_result` blocks in the whole request, in the order they appear. Anyone extending this to multiple turns should keep one ordered list covering every message and tool result.

**Labels: handle null.** A citation repeats the `source` and `title` of the result you supplied. The `source` is a string, while the citation's `title` may be a string or null, so display code needs a fallback.